A logistics software vendor sells to customers who buy Claude through different clouds. Its architect wants document generation from packaged instructions and scripts, but will only ship features that are out of beta everywhere the product runs.

Agent Skills, the folders of instructions, scripts, and resources that extend Claude through the API, have stable status. They are stable on four platforms: the Claude API, Claude Platform on AWS, Claude Models on Google Cloud (Anthropic managed), and Microsoft Foundry (hosted on Anthropic).

Foundry comes with conditions. Only deployments hosted on Anthropic support Skills, and the skill version download endpoint (`GET /v1/skills/{skill_id}/versions/{version}/content`) is unsupported there. To use Skills, the vendor needs credentials for the platform in question, the code execution tool in the request's `tools` array, and the Skills listed in the `container` parameter.